In the Model Context Protocol (MCP), the four kinds of primitives (Tools, Resources, Prompts and Tasks) are maintained as flat lists. Whether they could be arranged with more structure than that, and what servers and clients would each gain from the arrangement, is an open question under exploration. The body chartered to explore it is the MCP Progressive Disclosure Working Group.